Chat is one of the two kinds of work in unified Claude, which joins chat and Claude Cowork on web, desktop, and mobile. It is the back-and-forth that Claude Enterprise members already know: the member asks, Claude responds, and the member decides what happens next. As an example, a member who has already worked out a set of variances shares them and asks Claude to help draft a summary.